Diego leads support tooling at a retailer and wants to find the people who rely on the Atlassian connector so that he can invite them to test a new workflow. His report says how many distinct users there were, but not which ones.

Get Connector Usage (`GET /v1/organizations/analytics/connectors`), a beta endpoint for Claude Enterprise organizations, can break usage out per member. A row's `user_id` field is a tagged user identifier such as `user_...`, and it is present only when the request grouped by `user_id`. With an API key that has the `read:analytics` scope, Diego runs:

```bash
curl -g "https://api.anthropic.com/v1/organizations/analytics/connectors?date=2026-09-14&group_by[]=user_id&filter[]=connector_name:atlassian" \
    -H 'anthropic-version: 2026-10-21' \
    -H "Authorization: Bearer $ANTHROPIC_API_KEY"
```

The same tagged id works later in a `user_id` filter to scope results to one member.